To verify a Claude Enterprise MCP tunnel release, you refer to each of its three published artifacts by digest. The Helm chart's reference is `us-docker.pkg.dev/anthropic-public-registry/charts/tunnel@<chart-digest>`. The image that runs the setup component and `mcp-proxy` is `us-docker.pkg.dev/anthropic-public-registry/images/tunnel-gateway@<gateway-digest>`. The tunnel client's image is `us-docker.pkg.dev/anthropic-public-registry/images/tunnel-client@<client-digest>`. Replace each placeholder with that release's digest.